Sometimes a hand count from the raw rows of a data export disagrees with the figure in a finished workbook, such as the success rate listed for your strongest interview signal. The fix is to go back to the conversation and name the number that is off. Claude Opus 5.5, which built the signal audit to show which criteria predict success, then reconstructs that calculation and displays the steps it took. Run this check before changing any screening step based on the audit.